A marketing consultant at an agency on Claude Enterprise sent a client the link to a budget calculator he had made in a chat. The client can't open it. He asks an owner to check the organization's settings, and the owner confirms that External sharing is turned on.

The setting isn't the cause. The calculator is a legacy artifact, an artifact made in a chat that offers "Share & copy link" on Team and Enterprise plans. Links created with that button never open for people outside the organization, whether External sharing is on or off. Only members signed in with their Team or Enterprise account can use them. External sharing is what makes "Anyone with the link" available under Who has access, on artifacts that use the newer sharing options. Changing it won't let the client through this link.